A review attorney has found a contract that matters to her case. She wants to read it, see what has happened to it so far, label it, and eventually get it into the set handed to the other side. Her question is how much of that she can do through Claude.

The Epiq Discover tools in the Claude marketplace, built for the Epiq Discover eDiscovery platform, list capabilities along that path. Document retrieval covers metadata, text and markup, and document history is available too. The tools handle tagging and coding, as well as coding-form management. They also include promotion to review, summarization, and Bates-numbered productions, which are sets of documents produced with sequential identifying numbers. One condition applies at the last step: `create_production` is a destructive tool and requires human approval.